# Diagnosing Claude Code credentials with `/status`

Claude Code can draw a credential from several places, and the `/status` command reports which one is active. That makes it useful across several authentication errors.

With `Invalid API key · Fix external API key`, `/status` confirms which source Claude Code is really using. The active key may be one the user never set, because direnv, dotenv shell plugins, and IDE terminals can pull an outdated key from a project's `.env` file. Running `env | grep ANTHROPIC` in the same shell, or `Get-ChildItem Env:ANTHROPIC*` in PowerShell, exposes it. The remaining checks are typos, revocation in the Console, and a direct run of any `apiKeyHelper` script (the configured command that supplies a key) to confirm it prints a valid key on stdout. Unsetting `ANTHROPIC_API_KEY` and running `/login` switches to subscription authentication.

With `Could not resolve authentication method`, where the command runs matters. `ANTHROPIC_API_KEY`, `CLAUDE_CODE_OAUTH_TOKEN`, or cloud provider credentials must be set in the environment that launches the worker, not only in an interactive shell, so `/status` should be run from an interactive session in that same environment.

When a helper script fails, the `apiKeyHelper` row reads `Failing` and carries the latest failure's detail, such as the exit code and error output. The row disappears after the next successful run. Before v2.1.274, only the credential source was shown.

With `Your organization's settings need an update`, the useful output is the `Setting sources` line, which tells the administrator which managed sources the machine has. Any `Skipped sources` or `Partly applied sources` line should be copied along with it.